Telling an editable Claude Enterprise group from a read-only one takes a single lookup by ID. If `source_type` comes back `scim`, the identity provider owns the group and the Admin API only reads it. If it comes back `direct`, renames, deletion and membership changes are allowed. The lookup needs the group's `rbac_group_`-prefixed ID and an Enterprise Admin API key with `read:rbac_groups`. Over HTTP it is `GET /v1/organizations/rbac_groups/{rbac_group_id}`, and in the Anthropic Python SDK it is `client.beta.organization.rbac_groups.retrieve`.

```python
client = anthropic.Anthropic()

group = client.beta.organization.rbac_groups.retrieve("rbac_group_01UvWxYzAbCdEfGhIjKlMn")
editable = group.source_type == "direct"
```